**Sign-in stalls on laptops without the system's account component**

A university's identity engineer set up Claude Desktop so that staff sign in through the operating system's account broker, using the `broker` sign-in flow. On a few older department laptops the broker is missing or fails, and those people can't get in.

For third-party (3P) deployments, Claude Desktop v19.28495.1 (2026-12-15) added `browserFallback` to `inferenceIdpOidc` and `inferenceGatewayOidc`, for the `broker` flow. With `true`, sign-in continues in the browser when the account broker is missing or fails.

Two conditions apply. The redirect URIs of both flows, broker and browser, must be registered first, and `resource` must be left unset. The engineer registers both URIs, confirms that `resource` has no value, and then sets `browserFallback` to `true`.